**Changing a skill in anthropics/financial-services**

Changing a skill in the anthropics/financial-services repository takes two steps, because each named agent carries bundled copies of skills whose sources are stored elsewhere. The edit itself is made in `vertical-plugins/`. The change then has to be propagated into the agent bundles so that the copies match, and that is the job of this command:

```
python3 scripts/sync-agent-skills.py
```